The Zoho Books plugin for Claude includes a feature that its Claude marketplace listing titles "See what needs your attention today". A user with Zoho Books connected asks Claude for a quick rundown covering three things: overdue invoices, open quotes and pending orders. The listing says that the items come ranked by what matters most.